**A conversation about who can open a removal session in an EFS bucket**

Two engineers discuss the CloudFormation template for an Enterprise Frontier Safeguards (EFS) customer-held Amazon S3 bucket.

**Ines:** Start with the basics. Who gets into the transcripts or review role at all?

**Tomas:** A role with no path in AWS account `804820989669`, inside Anthropic's AWS organization as checked by `aws:PrincipalOrgID`. Its name must match `anthropic-storage-broker-*` for transcripts or `anthropic-review-broker-*` for review. It also needs one of the role's listed source identities and the external ID, which is `anthropic-efs:${OrganizationId}:${UserProfileId}`, or `anthropic-efs:${OrganizationId}` without a user profile ID.

**Ines:** Those are wildcards. Can any matching broker delete?

**Tomas:** No. Each trust policy adds a Deny called `OnlyNamedRolesMayRemove`. This is the review role's:

```yaml
- Sid: OnlyNamedRolesMayRemove
  Effect: Deny
  Principal: {"AWS": "*"}
  Action: sts:AssumeRole
  Condition:
    ArnNotEquals:
      aws:PrincipalArn: ["arn:aws:iam::804820989669:role/anthropic-review-broker-cases", "arn:aws:iam::804820989669:role/anthropic-review-broker-aws"]
    StringEquals:
      sts:SourceIdentity: anthropic-efs-review-removal
```

**Ines:** So two callers escape the Deny. What about transcripts?

**Tomas:** One caller. Assuming the role as `anthropic-efs-transcripts-removal` is refused for everyone except `arn:aws:iam::804820989669:role/anthropic-storage-broker-transcripts`. That session gets `s3:ListBucketVersions` on prefix `transcripts/*` and `s3:DeleteObjectVersion` on the objects there.

**Ines:** And a review removal session, once it is in?

**Tomas:** Its S3 actions are listing versions and permanently deleting review cases, summaries and notices, nothing more. Sessions named `anthropic-efs-review-cases` or `anthropic-efs-review-responses` each have all the other grants, and neither can delete.

**Ines:** Could the customer tell afterward which kind of session ran?

**Tomas:** Yes. Anthropic names the job in the source identity, and CloudTrail records it.